Someone who wants to build websites and applications, or manage a Cloudflare account, while working in Claude has a marketplace option for that job. According to its listing, it lets a user "use the whole Cloudflare API from Claude." The listing appears in the Claude marketplace on claude.com under the name Cloudflare, and it is the Cloudflare connector.